`budget_tokens` sets the thinking budget for extended thinking (thinking type `"enabled"`, now deprecated) on Claude Platform. Its minimum is 1,024 tokens, and a smaller value returns a 400 error. Without interleaving, meaning Claude doesn't think between tool calls, the value must also be less than `max_tokens`. A budget equal to `max_tokens` returns a 400 error, and so does a larger one.